The Team Chat get-started guide is part of the Zoom plugin, a Claude plugin kept at `partner-built/zoom-plugin` in Anthropic's knowledge-work-plugins GitHub repository. Its first step is titled "Pick Integration Type First." A developer chooses between two types of Zoom Team Chat integration: the user type, built on the Team Chat API, and the bot type, built on the Chatbot API. The guide warns about the cost of a bad choice: "If this decision is wrong, auth/scopes/endpoints will all mismatch."